**CSP violations in MCP app widgets**

Content Security Policy (CSP) violations are, according to Anthropic's build-mcp-app skill, the #1 reason MCP app widgets silently fail. The widget, which runs inside an iframe in the chat host, appears as a blank rectangle, and the main console shows no error. To debug the problem, the skill directs developers to open the iframe's own devtools console. It points to `references/iframe-sandbox.md` for more on the sandbox and CSP constraints.